A developer inherits a job-matching site whose configuration names four models that turn résumés, listings, and code samples into vectors: `voyage-3-large`, `voyage-3.5`, `voyage-3.5-lite`, and `voyage-code-3`. She wants to know whether these are current and what corresponds to each.

All four are previous-generation text embedding models from Voyage AI by MongoDB, the provider that Anthropic's embeddings guide covers because Anthropic has no embedding model of its own. `voyage-3-large` is the previous generation of `voyage-4-large`. `voyage-3.5` came before `voyage-4`, and `voyage-3.5-lite` came before `voyage-4-lite`. For code, `voyage-code-3` precedes `voyage-code-4`.

Each older model has a 32,000-token context length and vectors of 1024 dimensions by default, with 256, 512, or 2048 as options. Their four successors list the same figures. Before planning a move, she can check each model's lifecycle status and recommended replacement on MongoDB's "Model deprecations, lifecycle states, and support" page at `https://www.mongodb.com/docs/voyageai/models/lifecycle/`.